# Walkthrough: One Inference Hooks Exchange, from Header to Reply

This example follows one prompt through an AI security server, the HTTPS endpoint that gives Anthropic allow or deny verdicts for Inference hooks, a feature limited to Claude Enterprise organizations.

**1. The request arrives.** A proxy has rewritten `webhook-id` as `Webhook-Id`. Anthropic sent the name in lowercase, but proxies are free to re-case it, so the Python handler normalizes:

```python
lowercased = {name.lower(): value for name, value in headers.items()}
delivery = lowercased["webhook-id"]
```

**2. The server keys its work.** After the signature is verified, `delivery` becomes the idempotency key. It is unique to this delivery and equals the body's `request_id`.

**3. The server decides to block.** It replies with status 200 and this body:

```json
{
  "action": "deny",
  "deny_reason": "This prompt appears to contain customer payment card data, which your organization's policy does not allow.",
  "reference_id": "scan_01HXPT4R9V",
  "rule_version": 7
}
```

Only `action` is required. `rule_version` is the server's own addition, which Anthropic ignores as an unknown field. Permitting the prompt would take `{"action": "allow"}`, also with status 200.

**4. Anthropic reads the reply.** It takes up to 64 KiB, needs the body uncompressed, follows no redirect and disregards cookies.

**5. The fields go separate ways.** The end user sees `deny_reason` (on a file frame it might not get through, and on an allow it is ignored). `reference_id` stays hidden from the user and lands on the `inference_hooks_request_denied` compliance activity, so it must carry neither request content nor personal data.

**If step 3 had gone differently.** A 500 status, unparseable JSON or `"action": "reject"` would each be a webhook failure. No deny would be registered, and the organization's failure handling setting would settle the request.